**Q: I've administered Salesforce for years, so let me check my assumption. If we roll out Salesforce in Claude, people stay bound by the permissions they already have in Salesforce, right?**

Yes, that's correct. Everything in the Salesforce in Claude plugin works within a user's existing Salesforce permissions, and each person signs in with their own Salesforce account.

Licensing is a separate limit to plan for. The plugin includes prebuilt skills for sales, marketing, revenue, and B2B commerce teams, but which of those skills are available depends on the Salesforce licenses held. Two things therefore shape what someone can do with Salesforce in Claude: permissions bound their activity in Salesforce, and licenses determine the skills on offer.